**Which HTTP method changes a workspace member in the Claude API?**

POST is the method for updating a workspace member in the Claude API's beta organization endpoints. The request goes to the member's own path, which contains the workspace ID and then the user ID:

```
POST /v1/organizations/workspaces/{workspace_id}/members/{user_id}
```

A POST to the shorter path, without `/{user_id}`, is a different endpoint, Create Workspace Member. The POST that includes the user ID is Update Workspace Member.